Someone who has a website and wants email subject lines, preheaders, calls to action and responsive HTML built from it can look to the Claude marketplace on claude.com. One plugin there takes a website URL, plus a brand kit if the user has one, and produces those pieces. Design, copy and an email writer come together in that single pack, which is named Email Design & Copy - Automations.app.